A developer says roughly what the company pays for the Claude API each month, or pastes `usage` logs from the application, but has no usage and cost reports. That data supports a proportional claim about each cost lever, not a dollar range labeled `measured`. Any dollar conversion stays secondary, in a form like "(~ $Y at your reported $X/mo)". The unit for the savings ceiling at this tier is percent of current bill.